**Q: My company runs an LLM gateway for Claude Code. I've set the base URL and my key, and it works. Should I turn on the other gateway options too, just to be safe?**

No. An LLM gateway is a proxy your organization runs between Claude Code and the model provider, and the base URL and credential are the core of the setup. The additional settings cover special cases: custom headers (`ANTHROPIC_CUSTOM_HEADERS`), gateway model discovery (`CLAUDE_CODE_ENABLE_GATEWAY_MODEL_DISCOVERY`), a credential command (`apiKeyHelper`), and switching off background traffic (`CLAUDE_CODE_DISABLE_NONESSENTIAL_TRAFFIC`).

Add one only when your administrator's instructions ask for it, when your network's egress rules require it, or when troubleshooting a gateway error points to it. Some carry side effects. Turning off nonessential traffic, for instance, also disables auto-updates.